**Beyond having the right tabs and row counts, how does the initiating-coverage skill judge whether a model actually works?**

The success criteria for Task 2 (Financial Modeling) of the initiating-coverage skill, in Anthropic's anthropics/financial-services repository, include several tests of behavior. A successful model is fully dynamic, meaning that changing an assumption updates the model. It balances properly, in the balance sheet and in the cash flows. It is auditable and easy to follow. It also supports valuation analysis with proper free cash flow (FCF) calculations. These four points are among ten success criteria for the task.